**SessionStart hooks and startup latency in Claude Code cloud sessions**

A SessionStart hook runs each time a Claude Code cloud session starts or resumes, so its run time adds to every startup. Setup scripts differ because environment caching reuses a filesystem snapshot and skips them. A hook's install script should therefore skip finished work. This excerpt runs `npm install` only when the tracked files have changed since the last successful install:

```bash
hashes=node_modules/.install_pkgs.sha256

if ! sha256sum --check --status "$hashes" 2>/dev/null; then
  rm -f "$hashes"
  if npm install; then
    sha256sum scripts/install_pkgs.sh package.json package-lock.json > "$hashes" || rm -f "$hashes"
  fi
fi
```